**Whose account is Claude acting under in Slack?**

The answer depends on whether you are in a channel or a direct message. Message @Claude privately and the work runs on your personal Claude account, with the capabilities you have enabled there. Tag @Claude in a channel and the work is credited to the Claude identity that belongs to your organization. This split between organization identity and individual account is how Claude Tag operates in Slack, where it is a beta feature for Team and Enterprise plans.